**The /init command in Claude Code**

`/init` is the first command to run when you start using Claude Code on a new project.

```
/init
```

It makes Claude Code scan the codebase and take note of four things: the project structure, the dependencies, the commands and the coding patterns. The findings are then summarized in a file named `CLAUDE.md`, which Claude reads automatically in future conversations about the project.